Adalat AI's core engineering team, part of a legal-tech nonprofit building technology for courts in India and the Global South, relies on Claude Code for four kinds of work, according to Anthropic's case study. It uses Claude Code to validate architecture, to develop features, to resolve bugs rapidly, and as an additional layer of code review.